**Which identifiers select the thread to stream**

Streaming a thread's events through the Claude API's Managed Agents beta takes two string values, and both go in the URL path rather than in the query string or headers. One follows `/v1/sessions/` and picks the session. The other follows `/threads/` and picks the thread. In the Stream Session Thread Events endpoint, `GET /v1/sessions/{session_id}/threads/{thread_id}/stream`, these path parameters are named `session_id` and `thread_id`.